A developer at a property management company runs a maintenance agent on a self-hosted Claude Managed Agents server. The agent's MCP server entry uses `agent_token_header`, so its signed agent token (a short-lived JWT naming the agent) travels in the `Agent-Identity-Token` header. Her gateway test passed, but she suspects that it exercised a different header.

It did. The `cma-server check-gateway` command, which sends valid and invalid tokens to an MCP gateway, tests one header per run, and the default is `Authorization`. Adding `-agent-token-header` switches the run to `Agent-Identity-Token`:

```bash
./cma-server check-gateway -config check-gateway.yaml -agent agent_011CYm1BLqPXpQRk5khsSXrs \
  -url https://mcp-gateway.example.com/tickets \
  -agent-token-header
```

Here `check-gateway.yaml` is the command's own settings file, and `-agent` names an agent that the gateway allows. Because a run covers a single header, testing both headers takes two runs, one with the flag and one without.